To learn whether service account or federation resources still exist after an error caused by a missing `org:admin` scope, rerun the plan with a credential that has the scope. Put that credential on the provider block responsible for those resources. The beta `anthropics/anthropic` Terraform provider for the Claude API will then propose creating whichever ones have actually disappeared. Since the error alone says nothing about their existence, leave the state as it is and do not run `terraform state rm`.